**`inferenceGatewayOidc` and the credential kind**

In Claude Desktop on 3P, `inferenceGatewayOidc` is used together with `inferenceCredentialKind` set to `interactive`. The key names an external identity provider whose token is sent to the inference gateway. Leave it unset when the gateway runs its own sign-in and serves `<baseUrl>/.well-known/oauth-authorization-server`. The key is deprecated (its successor is `inferenceIdpOidc` with `external-idp`) but still works.

```json
"inferenceCredentialKind": "interactive",
"inferenceGatewayOidc": {
  "clientId": "<client-id>",
  "issuer": "<https-issuer-url>"
}
```